Seven months and about half the price of a conventional rebuild: those are the figures Anthropic's case study gives for replacing a project management system that a Korean construction company had run for 20 years. Work on the multi-billion-won project spanned November 2025 to June 2026, the month of go-live. The company that delivered it was LG CNS, the IT services arm of LG Group, working with Claude Code.